Four outputs should come out of a complex developer query about a Zoom integration: the skills chosen, the order to run them in, the assumptions made, and the actions to take next. Claude's partner-built Zoom plugin names them `selected_skills`, `execution_order`, `assumptions` and `next_actions`, and holds them as arrays in a JSON handoff contract. Two of the fields from its sample read:

```json
  "assumptions": [
    "embedded meeting experience required",
    "server-side event endpoint available"
  ],
  "next_actions": [
    "confirm OAuth scopes",
    "implement auth/token flow",
    "implement runtime integration",
    "implement event consumer and verification"
  ]
```

Producing all four is the goal set by the `zoom-general` skill's Query Routing Playbook.